Through the Messages API, interleaved thinking (Claude's reasoning between tool calls) is Available for seven models on every one of these platforms: Claude Models on Google Cloud (Google managed), Microsoft Foundry (hosted on Anthropic) and Microsoft Foundry (hosted on Azure). The seven are Claude Opus 5.5, Claude Opus 5, Claude Opus 4.8, Claude Sonnet 5.6, Claude Sonnet 5.5, Claude Sonnet 5 and Claude Haiku 5.5.